**Q: After a month of company newsletters in Claude, I finally know which layout I like and which Slack channels are worth reading. Is there anything to do with that besides retyping my instructions?**

Yes: give Claude that feedback and ask it to create a custom Skill. Tune your preferences over time in two areas, how you like the content formatted and which channels work best as sources of information. Once you have worked those out, tell Claude and request the Skill in the conversation, for example:

```
I like the dense layout with print-like typography, and #product-updates and #leadership are my best sources. Create a Skill for my weekly company digest.
```